Ravi publishes an open-source server that exposes his weather data over the Model Context Protocol (MCP). He hears about new security rules for installing local servers and worries that he must change his message formats or ship a new release to stay compatible.

He does not need to. SEP-1024, the MCP proposal created on 2025-07-22, places its new requirements on MCP client implementations, the apps that install and configure servers. It leaves the core MCP protocol and the wire format as they were, and its impact assessment says existing MCP servers remain unchanged. Because it governs client behavior rather than the wire protocol, it raises no backward compatibility issues at the protocol level. Under SEP-1024, Ravi's server code stays the same, and the work of adding consent dialogs falls to clients that offer one-click local configuration.